Joel Hron, CTO of Thomson Reuters, described Cowork to Anthropic less as a replacement for people than as a shift in where humans spend judgment. Cowork is Anthropic's agentic product for non-technical knowledge work, which his company was piloting. Hron put it two ways: "The human role does not disappear. It moves up the stack," and "The human role becomes validation, refinement, and decision-making. Not repetitive rework."